Freeform, the build-your-own breakout exercise in Anthropic's agent-sdk-workshop, gives more freedom than the pre-configured breakouts and asks for more work in return. The participant takes on three jobs. First, they pick the tool categories and sub-agents that the agent will use. Second, they write a system prompt from scratch. Third, they supply mock data, either by copying it from another breakout or by writing their own.